**Four questions before any template is written**

Who are this user's specific vendors, customers or teams? What specific action do they need? What varies from one execution to the next, for instance an invoice number, a priority level or a number of days old? How often will they use it? Claude is instructed to find these answers, labeled user context, operation, parameters and frequency, in the user's request before it writes a one-click email action template. The instruction comes from the `action-creator` skill of Anthropic's Email Agent Demo.